**The only off value for `workflows` and `subagents`**

`{"type": "disabled"}` is what switches off `workflows` (dynamic workflows) or `subagents` (delegation) on a Claude Managed Agents agent in beta. The setting then stays off until a later update turns it on again.

```json
{
  "multiagent": {
    "type": "multiagent_20261001",
    "workflows": { "type": "disabled" }
  }
}
```

`null` has the opposite effect. It resets a setting to its default, and the default for both is enabled, so the feature ends up on. These settings belong to the `multiagent_20261001` type, which Amazon Bedrock doesn't accept.